**Worked example: from creative review to a draft approval with Automations.app's ads plugin**

Suppose a marketing analyst is running two ad variants and wants to know which performs better, whether budget should shift, and how to put a change up for approval. She is considering the plugin Ads Reporting & Optimization - Automations.app from the Claude marketplace. On its listing she sees that the developer tier is Verified, a label for plugins from developers whose identity Anthropic has verified.

Her first request is about the two variants, so creative performance is the primary task. That matches the skill `ads-creative-review`, described this way: "Compare variants with comparable audiences, objectives, bidding, placements, dates and traffic." If her two ads ran to different audiences or over different dates, they would differ on two of the six points that the skill asks to be comparable.

Next she asks where the money should go. Budget allocation recommendations are now the primary task, and the relevant skill is `ads-budget-allocation`. It directs Claude to work from economics that are mature and comparable, and to use business conversion value.

Finally she wants to move a recommended change toward sign-off. Action approval and monitoring is the stated purpose of `ads-change-approval`, and this skill is draft only.

| Analyst's primary task | Skill | Instruction or limit |
|---|---|---|
| Creative performance | `ads-creative-review` | Comparable audiences, objectives, bidding, placements, dates and traffic |
| Budget allocation recommendations | `ads-budget-allocation` | Mature, comparable economics and business conversion value |
| Action approval and monitoring | `ads-change-approval` | Draft only |